A nightly job that downloads token and cost reports for a Claude Console organization can't run on a key that is limited to one workspace. Such keys, workspace keys among them, don't work for these reports. The job can instead use a personal key or a service account key whose scope is the organization, and it then acts with the permissions of that key's user or service account. This scope rule belongs to the Usage and Cost API, the legacy reporting API on Claude Platform.